To see how one connector figured in Office Agent activity on a particular day, the beta organization Analytics API on the Claude platform offers two levels of detail. The view that splits that connector's daily activity across Office products is the object `BetaAnalyticsConnectorOfficeMetrics`. When the interest is that connector's activity inside a single Office product on that day, the matching object is `BetaAnalyticsConnectorOfficeProductMetrics`. Both are scoped to a connector, not to a user.